An engineering manager, Hannah, has a list of features her team wants to build with Claude: a calculator for tiered pricing, a helper that tracks down failing code, a reader for new industry regulations, and a tool that compares hosting plans. She needs to know which of these gain from letting Claude work through the problem before replying.

All four are good candidates for extended thinking, the feature in which Claude reasons step by step before producing its final response. Extended thinking helps with math and multi-step logic, with code debugging, with regulatory analysis, and with anything that involves trade-offs or comparing options. Each item on Hannah's list matches one of those categories. On Claude Opus 5, thinking is adaptive and on by default, and her team can adjust depth with the `effort` parameter inside `output_config`.